**Managed settings in Claude Code**

Managed settings are the Claude Code settings that an organization deploys, intended for security policy and compliance requirements. They can come from three kinds of source: a `managed-settings.json` file, an MDM policy, or server-managed settings delivered from the claude.ai console. They apply to every project on every machine the organization deploys them to, or that you sign in to with your organization account. Of the three, only server-managed settings reach a Claude Code cloud session.